Setup for Enterprise Frontier Safeguards (EFS), a beta program from Anthropic, comes with a warning that some choices can't be undone by the company that made them. Three examples are named: linking another of the company's organizations, selecting **Customer use** as the way an organization is used, and accepting the terms. These choices come up in the Verification Portal, Anthropic's site for applying to programs, when an approved company that uses Claude through a vendor turns EFS on.